**Briefing: Basecamp Research's claims for EDEN, and the tools on offer**

*Subject.* EDEN by Basecamp Research, a research-use-only connector for Claude built on EDEN, which Basecamp Research describes as its frontier biological foundation model.

*Training data.* EDEN was trained on BaseData. By Basecamp Research's account, this is the world's largest biological dataset: over 10 billion novel genes, drawn from more than a million species gathered across 200+ sampling expeditions in 30+ countries.

*Provenance.* The company states that informed-consent and benefit-sharing agreements cover the collection of every sequence in BaseData. It adds that each sequence is traceable to country-specific collection permits.

*Antibiotic results.* Basecamp Research's listing says that 97% of the antimicrobial peptides designed by EDEN are active in the lab. It also reports that one candidate, tested in mice, showed efficacy comparable to last-resort antibiotics.

*Vaccine target selection.* For EDEN-Immunogenicity, the capability that prioritises vaccine targets, the company claims a saving in time: weeks of empirical target selection are reduced to a single workflow.

*Attribution.* The dataset size, the provenance statement, the lab and mouse results and the time saving are all Basecamp Research's own claims.

*Tools.* The connector exposes six tools to Claude. Two carry the names of the scientific tasks, `generate_antimicrobial_peptides` and `predict_immunogenicity`. Four carry the names of dataset operations: `create_dataset_upload`, `create_dataset_download`, `list_datasets` and `delete_dataset`.